**Tool Versions** is a control in the sidebar of the web interface that ships with Claude's computer use reference implementation (`computer-use-demo` in the `anthropics/claude-quickstarts` GitHub repository). It is where the `computer_toolset_20260801` toolset gets selected. Choose a model that supports the toolset first, such as Claude Opus 5.6 (`claude-opus-5-6`), and then pick the toolset there.